An open-source documentation generator uses the `ant` CLI, the command-line tool for the Claude API, to draft release notes. On the maintainer's laptop it works well: he runs `ant auth login`, approves in the browser, and continues. Now he wants the build pipeline to do the job on every tagged release, inside a container where no person is present to click anything.

Workload Identity Federation (WIF) is the fit. It provides non-interactive authentication on Claude Platform for CI, servers and containers. Interactive sign-in is intended for local development and scripting on a developer's own machine. Even `ant auth login --no-browser` needs someone to paste a returned code into the terminal.

He keeps interactive sign-in for his laptop and uses WIF for the pipeline. To diagnose which credential the job picked, he runs this command, which prints the selected source, federation included:

```bash
ant auth status
```